**Q: My Claude Approvals classifier rates changes low, medium or high. How does a rule act on the rating?**

Compare the classifier's answer with a value in the rule's condition. For a custom classifier defined in the folder `.claude/classifiers/change_risk/`, whose name in rules is `repo/change_risk`, the condition in `.claude/approvals.yml` is:

```yaml
if: "repo/change_risk = low"
```

That condition is true when the model answered `low`. The left side is the classifier's name, and the right side is one of the answers listed under `outputs` in its `def.yml`. A common use is to require fewer approvers under that condition, such as one person instead of two. Claude Approvals is in public beta for organizations on Team and Enterprise plans.